Priya runs deployments for a small logistics company and wants Claude Code to stay away from one internal database. Her first draft of a block rule spells out the full connection string, password included, so that nothing is ambiguous.

The password should come out before she saves. Auto mode is the Claude Code mode that runs without routine permission prompts and sends tool calls through a classifier instead. In that mode, Claude can read the deny rules in her settings, which lets it avoid blocked actions. Claude can also quote a rule in its replies, so a secret written into rule text could show up in the conversation.

Priya describes the action in prose and leaves the credential out:

```json
{
  "autoMode": {
    "hard_deny": [
      "$defaults",
      "Never write to the shipments production database"
    ]
  }
}
```

The `"$defaults"` entry keeps the built-in rules in that list.